An IT administrator at a game studio wants testers to keep poking at builds on a simulated iPad next to their Claude conversation, while Claude itself stays away from the device. A wiki note asking people to decline the permission prompt isn't enough, because anyone can click allow.

The `disableMobileSimulatorTools` managed setting fits. Managed settings are the ones an organization sets for its members, and this one blocks Claude's simulator tools in Claude Code Desktop, where the iOS Simulator pane is in public beta on macOS. Nobody can override it from within the app. The pane remains usable, so testers still tap through the app themselves.

```json
{
  "disableMobileSimulatorTools": true
}
```

Members see "Claude's iOS Simulator tools are turned off by your organization." in the pane. Getting the tools back requires the administrator to remove the setting.